# Design note: a phase tracker for Managed Agents workflow runs

**Goal.** Show users which phase a workflow run is in. In the Claude Managed Agents beta API, a workflow run is background work started by the session's agent, and its plan may declare phases.

**Building the rows.** The tracker draws its layout from `workflow_run.created`. The run's `name` becomes the heading; it is either the agent's own wording or a name the server assigned. The `phases` array gives the rows in the order the plan declares them, each with an `id`, a `name` and a `description`. Two cases need handling. A `description`, on the run or on a phase, is `null` when the agent gave none, so the subtitle is hidden. The `phases` array can also be empty, in which case only the heading is shown.

**Opening a row.** A `workflow_run.phase_started` event means the plan entered a phase. It identifies the phase by `workflow_run_phase_id`, which equals one of the `id` values from `phases`, so rows are keyed by that id. The tracker also stores the event's own `id`.

**Closing a row.** Each started event gets exactly one `workflow_run.phase_ended`, whose `phase_started_id` names the started event that opened the phase. These all arrive before the run's `workflow_run.status_ended`, so no row is left open once the run has ended.

**Wording of the closed state.** The tracker labels closed rows "ended" and shows no checkmark. A phase closes when the plan leaves it or when the run's end closes it, and the event states neither the reason nor whether the phase's work was finished.